`-max-concurrent-handoffs` caps how many sessions `cma-dispatcher` (anthropics/anthropic-cli) provisions at one time. While that many handoffs are in flight, the dispatcher's loop does not poll the CMA environment's work queue. A handoff is the process of getting a session to a running sandbox pod that collects its work item. The flag's default is `0`, which reads the warm pool's replicas, or uses 8 when that read fails.